`total_cost_usd`, `duration_api_ms` and `modelUsage` changed their timing for one kind of result in version 0.3.239 of the Claude Agent SDK for TypeScript. In one-shot mode, a result can be held back for background subagents. The change made such a result report these three values as of its release. Previously they came from the snapshot taken at the end of the turn.